**Credential precedence and `inferenceCredentialKind`**

`inferenceCredentialKind`, when set explicitly, removes the ambiguity that arises in Claude Desktop on 3P if several Amazon Bedrock credentials are configured. Otherwise the app takes the first credential present in this order:

1. Identity provider sign-in (`inferenceIdpOidc`)
2. In-app AWS sign-in (`inferenceBedrockSso*`)
3. Named profile (`inferenceBedrockProfile`)
4. Credential helper (`inferenceCredentialHelper`)
5. Bearer token (`inferenceBedrockBearerToken`)